**Testing a `PostToolUse` webhook hook (Claude Agent SDK)**

`PostToolUse` hooks in the Claude Agent SDK run after a tool call succeeds, so a webhook callback on this event is verified in three steps. Register the callback under `PostToolUse`, set the webhook URL to an endpoint you can watch, and send a prompt that uses a tool. A POST with the tool name and timestamp shows that the hook fired. In this TypeScript registration, `webhookNotifier` is the callback that sends the POST.

```typescript
for await (const message of query({
  prompt: "Refactor the auth module",
  options: {
    hooks: {
      PostToolUse: [{ hooks: [webhookNotifier] }]
    }
  }
})) {
  console.log(message);
}
```